**Q: I'm new to all this. Where can I read what Anthropic does with the inputs and outputs it keeps from models like Claude Fable 5.2?**

Look in Anthropic's Privacy Center, which describes how Anthropic uses inputs, outputs, and other information from commercial and consumer plans. That covers data retained from Covered Models such as Claude Fable 5.2, which are the models Anthropic has designated for additional safeguards and whose prompts and completions are retained for at least 30 days by default.

The Privacy Center has two separate collections, so choose the one that matches your plan:

- Commercial Customers: https://privacy.claude.com/en/collections/10663361-commercial-customers
- Consumers: https://privacy.claude.com/en/collections/10663362-consumers